Answering an incoming demand letter with an outbound demand of one's own is one of the routes available after triage in Anthropic's litigation-legal plugin, from the claude-for-legal repository. If the user chooses this counter-response, Claude is instructed to forward the counterparty, the triage context, and the desired outcome as the response. The `demand-received` skill, which performs the triage, specifies this step, and the skill that takes those details is `/demand-intake`.